An online grocery service wants buyers to check supplier prices from claude.ai through a private Model Context Protocol (MCP) server. The developer has a spare Linux machine today, while a Kubernetes cluster belongs to another team. He wonders whether he must wait for cluster access or hand-build something himself.

Neither is required. An MCP tunnel in Claude Enterprise connects the server through a tunnel stack, a few containers from Anthropic's published images, and there are two ways to deploy it: Helm on Kubernetes, or Docker Compose on a Linux host. Docker Compose suits his spare machine, and Helm suits the cluster.

Once the organization has tunnel access from its Anthropic account team, an Owner creates the tunnel and tokens under **Organization settings > Tunnels**. He runs the stack with those tokens, and the Owner adds a connector under **Organization settings > Connectors**.